**Finish** is the final step of the organization setup wizard in Claude for Government, coming after **Products**. It shows the full readiness checklist for the organization. An organization owner who wants to know what the individual checks mean can find the explanations in the Readiness page documentation.